**I assumed the trace files in my `/claude-api build-eval` setup were redundant, since `results.jsonl` already has the scores. Can I stop writing them?**

Keep them, because the two files serve different purposes, and the report builder expects both for every variant (each evaluated version of your Claude app).

`results.jsonl` holds the per-case scores, perf metrics and tags. If it is missing, the report has no data at all.

`traces/<id>_rep<k>.json` holds the transcript of each case, turn by turn. If those files are missing, the report offers no click-through from a case to its conversation, and you can't audit behaviour. You would see that a case earned a certain score with no way to read what the app did to earn it.